# Worked example: enabling Bash sandboxing in Claude Code on Ubuntu

Priya uses Claude Code on an Ubuntu laptop. She wants a mistaken shell command to fail instead of deleting files in the wrong folder, so she decides to enable Bash sandboxing, which runs Claude's shell commands under limits set by the operating system.

Ubuntu is Linux, and that determines her order of work. Linux and WSL2 users install two packages first, so Priya follows the installation in "Set up Bash sandboxing" in the Claude Code docs before touching anything in Claude Code. A colleague on Windows would run Claude Code in WSL2 and install two packages first as well.

With the packages in place, she starts Claude Code in `~/my-app`, runs `/sandbox`, and picks a sandbox mode.

Claude then runs two commands that she approves in the Manual permission mode:

```
touch notes.txt
touch ~/notes.txt
```

The first creates an empty file in `~/my-app`. The second fails with `Read-only file system`. Priya takes that message to the "Troubleshoot Bash sandboxing" page, which is where the Claude Code docs direct anyone whose command breaks after sandboxing is switched on. Here the cause is that her home folder lies outside the locations where sandboxed commands can write by default.

The same troubleshooting page matters to her for a second reason: it holds the AppArmor profile for Ubuntu.

Priya treats the sandbox as a way to catch mistakes and not as a security boundary, since a malicious repository could get around it. If she needs to limit what Claude Code itself can reach, she will run it in a container or virtual machine.